**A hooks setting that also turns off machine creation in Claude Desktop**

Switching off hooks can have a result that seems unrelated: the entries that let Claude Desktop users create remote machines from a command stop working. Those entries are defined under `sshHostCommands`, and an administrator's own entries are affected. The setting responsible is `disableAllHooks`, so an organization that wants users to create machines this way can't also disable hooks through that key.